During code review for a concert-ticket resale app, a reviewer spots this line in the schema sent to Claude Opus 5. The author replies that it has always been accepted:

```json
{ "type": "string", "nullable": true }
```

The author is right about today's behavior. For structured outputs, the Claude Platform feature that makes output follow a JSON schema, Claude Mythos Preview and models numbered 5.5 or lower accept most keywords that aren't part of JSON Schema. OpenAPI's `nullable` is one of them.

The reviewer is right about the risk. Later models return an error for such keywords, so the schema shouldn't rely on them. A type array expresses "string or nothing" in JSON Schema itself:

```json
{ "type": ["string", "null"] }
```

On Opus 5 and the other earlier models, that form counts toward the limit of 16 parameters with union types per request.